**Q: Before any numbers go into the spreadsheet, what groundwork does Anthropic's comps-analysis skill ask Claude to do?**

Four steps come before building, according to the comps-analysis skill in the market-researcher plugin of the financial-services repository. The first is defining the peer group, whose companies must be truly comparable, with a similar business model, scale and geography. Next is choosing the right period: LTM (last twelve months) smooths seasonality, and quarterly data shows trends. Units are then standardized upfront, because the skill says the decision between millions and billions affects everything. The fourth step is mapping data sources, so that the origin of each number in the comparable company analysis is known.